**How can I tell web search charges apart from token charges in the Claude API cost report? The `cost_type` field comes back null for me.**

Add `description` to your grouping. In results from the legacy `GET /v1/organizations/cost_report` endpoint, both `cost_type` and `description` stay `null` unless the request groups by description.

```bash
curl -G https://api.anthropic.com/v1/organizations/cost_report \
    -H 'anthropic-version: 2026-10-21' \
    -H "Authorization: Bearer $ANTHROPIC_API_KEY" \
    -d 'starting_at=2025-08-01T00:00:00Z' \
    -d 'group_by[]=description'
```

With that grouping, `description` describes the cost item, and `cost_type` takes one of four values: `"code_execution"`, `"session_usage"`, `"tokens"` or `"web_search"`. Compare the `"web_search"` items with the `"tokens"` items to get your split. Grouping by `workspace_id` alone leaves both fields `null`.